handoff.md is the file that the Default Attack Surface Reduction stage of the Claude Security plugin's attack-surface-analysis skill writes for stage 2, following the specification in SKILL.md. It records the pin that reachability claims are relative to, the entry points, and what the default configuration actually enables. It also holds the confirmed candidates, one line each with their movement along the reachability axes, plus the gates (patches that make unused code harder to reach), regression.patch, summary numbers and open items.